Tasklet sent every LLM call in its product to a Claude model at the time of Anthropic's case study on the company. Standard business workflows ran on Claude Sonnet 4.6. Users tackling complex, multi-step reasoning could step up to Claude Opus 4.6 with extended thinking. Tasklet is a startup whose cloud agents carry out tasks that users describe.